**My deploy job treats any 500-level response as "nothing happened" and reports the old plugin version as live. Is that right for the Claude Enterprise Plugins API?**

No. After any `5xx` from `POST /v1/organizations/plugins/{plugin_id}`, the served version might have changed. Repeating the request is safe, so retry with backoff up to a limit you choose. Before the job gives up, fetch the plugin and read `served_version_id`, as in this Python SDK snippet:

```python
import anthropic

client = anthropic.Anthropic()
plugin = client.organization.plugins.retrieve("plugin_01Hq3vX8kZcN2mB7pR4tY9wL")
print(plugin.served_version_id)
```

A `503` is usually temporary, for example when a content scan result is unavailable. If it keeps happening, choose another version or contact support.